**Design note: credentials over the life of a Docker Compose MCP tunnel (Claude Enterprise)**

Two credentials keep the stack running, and each needs different handling.

The **connect token** is what Anthropic accepts from the tunnel client. It is written once before startup, into `data/connect-token`, readable only by its owner (mode 0400, UID and GID 65532). A silent `read -rs TOKEN` captures it, and it reaches the file through a pipe:

```bash
printf %s "$TOKEN" | sudo install -m 0400 -o 65532 -g 65532 /dev/stdin data/connect-token
sudo ls -l data/connect-token
```

Once the listing shows a nonzero size and the present time, `docker compose up -d` from the deployment directory starts the stack.

The **server certificate** is the one that `mcp-proxy` uses. When the stack's setup component issues it, its lifetime is 90 days. Renewal is the job of a command that the engineer schedules:

```bash
cd /path/to/mcp-tunnel && docker compose run --rm -T setup renew-cert --output=dir:/data --renew-before=720h
```

The value `720h` equals 30 days, the remaining lifetime at or below which the command renews. Earlier than that, it skips the renewal, which is why a trial run on a new install reports `server certificate not yet due for renewal; skipping`.

The schedule is daily. Cron is one suitable tool, the job's user needs access to Docker, and a failed run should raise an alert. This applies both to the **Setup token** option and to the **Your own CA** option. The single exception is **Your own server certificate**: that deployment has no setup component and no renewal job, so you renew the certificate yourself before it expires.